Two oddities show up in one week at a bookshop whose agents share notes on author events. A note that one agent removed came back with a colleague agent's newer wording. Another note, cleared from the shared copy, returned with text that a running agent had just added.

One pattern explains both. In Claude Managed Agents (beta), a worker syncs each `access: "read_write"` memory store with the self-hosted sandbox. When a change on one side meets a deletion on the other since the previous sync, the changed content survives:

- Changed in the store, deleted in the sandbox: the worker writes the store's version back to the sandbox.
- Deleted in the store, changed in the sandbox: the worker creates the memory again from the file.

In the first case, the agent's deletion is lost without the agent being told. A warning in the worker's log is the only sign.